The Belvo MCP connector for Claude, which lets Claude use a person's own financial information, is available for data sources in two countries. In Brazil, it covers bank accounts and INSS records. In Mexico, it covers SAT records and IMSS records. Belvo's listing in the Claude marketplace states the availability this way: "Available for bank accounts and INSS records in Brazil, and SAT and IMSS records in Mexico."